**No Plugins entry in the Claude Desktop sidebar**

If the sidebar of Claude Desktop in a Claude for Government deployment has no item labeled **Plugins**, the app may be older than version 18.57950.0. Those earlier releases keep a user's plugins, the packages that extend Claude with skills, hooks, and similar capabilities, one level deeper. The user opens a differently named sidebar item and then selects its **Plugins** tab. That older item is **Customize**.